`md5`, a field of the Claude Compliance API's chat file metadata, holds the lowercase hex MD5 of the file's preferred downloadable variant as recorded at upload time. It is null when no stored hash is available. A second checksum comes from the sibling `/content` endpoint, which sets a `Content-MD5` header, base64-encoded per RFC 1864 and computed over the exact bytes served. If the field and the header disagree, the header is authoritative.